The founder of a small scheduling tool for dental offices heard in interviews that receptionists struggle with rescheduling, and she wants firmer support before acting. The synthesize-research skill in Anthropic's product-management plugin calls the approach triangulation: strengthening a finding by combining multiple data sources. It names three kinds.

- **Methodological triangulation** asks the same question with different methods, such as interviews plus a survey plus analytics.
- **Source triangulation** uses the same method with different participants or segments.
- **Temporal triangulation** checks the same observation at different points in time.

For her finding, the first kind means surveying receptionists and looking at usage data. The second means interviewing office managers or staff at larger practices. The third means checking whether the rescheduling difficulty appears again at a later date. The skill says a finding supported by multiple sources and methods is much stronger than a single-source one.